When a database lookup times out or a requested record is missing, the application running the tool knows what went wrong, and Claude needs that information in order to adapt. An application built on the Claude API should therefore catch the failure and describe it clearly to Claude, for instance "Order 4417 does not exist," in place of crashing or returning nothing. Anthropic lists this among its tool use tips as handling errors gracefully.